**Q: I assumed the Whimsical plugin for Claude just turns a written prompt into a fixed picture that nobody can change afterward. Is that how it works?**

No. The plugin's listing in the Claude marketplace says it turns ideas, conversations and code into visual explanations, editable diagrams and shared documents in Whimsical. That description differs from your assumption in two ways. On the input side, the starting material can be a discussion or a piece of code as well as an idea. On the output side, the diagrams are editable, and the plugin also produces shared documents. The results are saved in the user's Whimsical workspace, where editing can continue.